Client-side trace records from a piano-practice app have vanished from the dashboard, while the records of Claude's own work keep arriving. The developer stares at the export settings in the Claude Console, where everything shows **Healthy**.

The two kinds of record take different routes. Claude SDK tracing produces OpenTelemetry spans that give observability into the client, and they go directly from the app's environment to its exporter. The **Delivery** column concerns something else: the spans that the Claude API sends to a destination, meaning the OTLP endpoint and credentials registered with the API. The place to investigate is therefore the app's own environment and exporter. Once the SDK spans are delivered, the service that the team chose holds them outside Anthropic, under that service's retention and access controls.